By the time a head of a platform team finishes her manual review of project data, the small delay she spotted has already grown into a serious one. LaunchNotes says it built toward this need with Graph, its developer productivity product founded on Claude in Amazon Bedrock. CEO Tyler Davis stated the aim in Anthropic's case study: "Our goal is to help engineering managers anticipate and prevent problems before they escalate." He also described the time saved, saying, "Graph transforms hours of manual analysis into instant insights." Graph combines data from GitHub, Jira, and Linear with Claude's analysis. Both statements come from Davis, the first as the company's goal and the second as his description of what Graph does.